**Q: Moving tasks out of the MCP core sounds like a demotion to me. Is the feature being quietly phased out?**

No. SEP-2663, the Model Context Protocol (MCP) proposal created on 2026-04-27, describes tasks (asynchronous handles that a client polls for a result) as a future foundational building block of MCP. It makes them an official extension so that the feature has time to incubate and evolve on real-world implementation feedback without being tied to the core specification's release cadence. The stated intent is to promote the extension into the core protocol once it has stabilized and achieved broad adoption. SEP-2663 is a Final record of the accepted design, so the current MCP specification and changelog show what has happened since.